**Write the list filter as if it saw one agent**

Picking fields out of a Claude API list with the `ant` CLI takes no loop and no reference to the response's outer wrapper. Name the fields as they appear on a single item, and the selection is repeated for every result. For the beta agents list, `{id,name,model}` yields those three fields per agent:

```sh
ant beta:agents list --transform '{id,name,model}' --format jsonl
```

The flag doing this is `--transform`, whose value is a GJSON path. Under `--format raw` the per-item behavior doesn't hold, and the path runs on the envelope instead.